Reading failed eval cases for a Claude-powered meeting summarizer, a developer finds summaries that he would happily ship. He then notices that the prompt asks for brief output while the scoring rubric rewards exhaustive detail.

Both observations match the grader disagreement bucket in the hill-climbing guide of the `claude-api` skill, which covers improving a Claude app round by round against a fixed eval. A failure belongs there when the model's output looks correct but the grader marks it wrong, or when the prompt and the rubric ask for different things.

Another round of prompt content is the wrong tool for these cases. The developer should fix the grader, then re-grade every variant in place from its stored outputs. A variant is one version tried during the loop. All of them need the corrected grader, not only the latest, so that their scores remain comparable.